**To keep behaviour unchanged when we move the `anthropic` Python SDK to 1.x, I plan to search and replace every `AnthropicBedrock()` with `AnthropicBedrock(aws_region="us-east-1")`. Safe?**

No. The argument takes priority over `AWS_REGION` and the profile, so a blanket replacement would override any region your deployments already set.

Take each `AnthropicBedrock()` or `AsyncAnthropicBedrock()` construction that lacks `aws_region=` and check whether the deployment provides a region: env files, Dockerfiles, deployment manifests, AWS profile config. If it does, leave the call alone. If it doesn't, the call needs `aws_region=` or `AWS_REGION`, since 1.x raises `ValueError` without a region. Hardcoding `"us-east-1"` is right only where that old implicit default was the region really in use. When you can't tell, ask the deployment's owner instead of guessing.